When an @Claude session has more than one identity profile bound to it, its GitHub access is the union of the repos those profiles permit. If one bound profile allows a first repo and another allows a second, the session can reach both, because no profile's list replaces another's. Each grant covers reading, with writing as an optional addition. The setting that behaves in this additive way is called repository permissions, and it lives on the identity profile, as the claude-tag-troubleshoot plugin's `config-guide` skill describes.